**We're deploying self-hosted Claude Managed Agents. Do we have to build per-session isolation for workers ourselves, or does something handle it?**

That depends on how the workers get started. A worker is the program that runs the agent's shell and file tools, and it doesn't isolate the `bash` shell on its own, so its surroundings matter.

Two deployment methods give each session separate surroundings: the Docker Compose stack and the `cma-sandboxes` Helm chart both start every session's worker in its own container or pod.

Starting a worker by hand, for example with an `ant beta:worker` command, leaves the isolation to you. Run it in a disposable container or VM, and keep anything you need to protect out of it.